**`diagnostics.cache_miss_reason` in beta Messages API responses**

`cache_miss_reason` sits inside the `diagnostics` object of a response from Claude's beta Messages API (`POST /v1/messages`). It explains why the prompt cache could not fully reuse the prefix from an earlier request, namely the one identified by `diagnostics.previous_message_id`. The field can be `null`, which means that the diagnosis is still pending: the response was serialized before the background comparison completed.

```json
{"diagnostics": {"cache_miss_reason": null}}
```